**Faster prototyping and model testing at Slack**

Prototyping and model testing went faster for Slack's Engineering and Product teams thanks to close collaboration with Anthropic, according to a Slack executive in Anthropic's customer case study. He also credited Claude's capabilities with enabling meaningful improvements across the Slack platform. The executive is Samuel Messing, who is Slack's VP of Engineering for search and AI.